**How to review a managed Claude Code deployment after updating to 2.1.117**

These steps are for an administrator whose Claude Code installations moved from before version 2.1.113 to version 2.1.117.

1. **Note the new download host.** Since 2.1.116, Claude Code and its installer fetch releases from `https://downloads.claude.ai/claude-code-releases`. The previous location was a Google Cloud Storage bucket on `storage.googleapis.com`.

2. **Re-read the marketplace settings.** The managed settings `blockedMarketplaces` and `strictKnownMarketplaces` control the marketplaces that plugins come from. From 2.1.117 they are enforced whenever a plugin is installed, updated, refreshed or autoupdated.

3. **Add exceptions to network wildcards.** Where `allowedDomains` holds a broad wildcard, list any specific domain that should stay blocked in `sandbox.network.deniedDomains`. This setting, added in 2.1.113, blocks the domain even though the wildcard would permit it.

4. **Check the telemetry fields.** Version 2.1.117 extended the OpenTelemetry data that Claude Code emits:

| Data | Addition | Condition |
|---|---|---|
| `user_prompt` events | `command_name`, `command_source` | For slash commands |
| `cost.usage`, `token.usage`, `api_request`, `api_error` | `effort` attribute | When the model supports effort levels |

5. **Decide on command-name detail.** Names of custom and MCP (Model Context Protocol) commands are redacted by default. They appear only when this variable is set:

```bash
export OTEL_LOG_TOOL_DETAILS=1
```